**Q: I keep getting `grant_required` when I register our bucket with the Claude Admin API. Is that a missing IAM grant in my Google Cloud project?**

No. Registration for customer-owned storage, part of Enterprise Frontier Safeguards (beta), creates nothing in Google Cloud. In `error.details.error_code`, `grant_required` means that Anthropic hasn't approved your organization to use customer-owned storage.

Two related codes also concern your organization rather than your project:

- `organization_not_eligible`: Anthropic doesn't offer customer-owned storage to your organization. The error's `message` gives the reason or asks you to contact your Anthropic account team.
- `provider_not_allowed`: customer-owned storage on Google Cloud Storage isn't available for your organization. Contact your Anthropic account team.